**`starting_at`**

`starting_at` is the required query parameter of `GET /v1/organizations/analytics/usage`, the Claude API's beta Get Token Usage By Dimension endpoint. It sets the inclusive start of the range as a timezone-aware RFC 3339 timestamp. Two lower bounds apply. The value must be no earlier than 2026-01-01T00:00:00Z, and on the first page it must fall on a UTC day no more than 456 days before the current UTC day.

```
GET /v1/organizations/analytics/usage?starting_at=2026-03-01T00:00:00Z
```